**`credential_already_exists` after a retry**

`credential_already_exists` often needs no fix when it follows a resent request to add a credential through the Claude Tag API, which is in beta for Claude Enterprise organizations only. The status is `409` and the message reads:

```text
another credential of the bundle has the same allowed_hosts and path_prefixes
```

In the retry case, the credential that the Bundle already has is usually the one stored by your first request, and nothing more has to be done. Find its ID in `error.details.credential_id`.